**Reducing ambiguity before a Claude Code handoff**

Output quality in Claude Code rises with the specificity of the request. Ambiguity is therefore something to remove early, before the task is passed to Claude and not after work is under way. The habit that the Claude Code team suggests for this is writing detailed specs up front, so that Claude starts from precise instructions.